# Worked example: tracing an Excel freeze during a Claude for M365 request

A user reports that Excel on Windows stopped responding at about 2:40 PM while Claude for M365 was editing a large workbook. The admin already has the time and the transcript, and now checks the machine.

**Reliability Monitor.** The admin presses Windows+R and enters `perfmon /rel`. The timeline shows an Excel problem on the reported day.

**Event Viewer.** In Windows Logs, Application, an event from `EXCEL.EXE` appears near 2:40 PM with the number 1002, which marks a hang and agrees with the user's account. Event 1000 would have meant a crash, and it would have named the faulting module.

**Windows Error Reporting.** Every crash or hang gets a report. The admin looks first in the signed-in user's folder, `%LOCALAPPDATA%\Microsoft\Windows\WER\ReportArchive`, and finds nothing for that time. The report turns up in the machine-wide folder, `C:\ProgramData\Microsoft\Windows\WER\ReportArchive`.

**Office Telemetry Log.** This log has no events for the incident, because nobody had turned on the `EnableLogging` policy. The admin enables it so that later add-in CPU or runtime error events can be recorded, and notes where to look next time:

```text
%LOCALAPPDATA%\Microsoft\Office\16.0\Telemetry
```

A colleague asks whether the Office Telemetry Dashboard could show this data. Microsoft no longer supports the dashboard, but it keeps the log, so the admin relies on the log.

All four records in this example are available on Windows only.